Image inputs need a second look when Messages API code moves to Claude Opus 5.6 from Claude Opus 4.6, Claude Opus 4.5 or Claude Opus 4.1. The migration checklist names two things to recheck if your requests send images: costs and coordinates. The item is conditional, so it concerns only applications that send images and start from one of those three models.